**Questions and answers: freee, freee-mcp and AI-run back-office work**

*What is freee-mcp's release status?*
freee released freee-mcp as official open-source software (OSS). The design philosophy behind it was one of the subjects of a Code with Claude session given for freee.

*Who gave that session?*
The presenter was Ryu Yokoji, who holds two titles at freee: Co-Founder and CAIO.

*What larger effort did the session describe?*
Yokoji's talk concerned a ground-up rebuild of freee's product. According to the session page, freee wants to be the software-as-a-service (SaaS) product that AI finds easiest to use, so ease of use is judged from the side of the AI.

*What is the customer supposed to receive once the product works this way?*
The page states the aim as "back-office work finishes itself and only the outcome reaches the customer." It presents this as the purpose of the rebuilding that freee is carrying out.

*How much of the work is AI meant to handle?*
The session dealt with AI fully running core operations, with accounting and payroll named as examples. It tied that level of responsibility to guardrails, the controls on an AI's actions, and Yokoji walked through the ones that let AI run those operations in full.

*Did the talk cover the customer's changing role?*
Yes. Alongside freee-mcp's design philosophy and the guardrails for accounting and payroll, Yokoji's third topic was the shift of customers becoming builders.